Data terms in Linked billing (Claude Platform OAuth, beta) are those of the organization where the requests run, which is yours. After a customer moves off their own Claude API key, four of their arrangements don't apply to requests sent this way: zero data retention, a business associate agreement (BAA), customer-managed encryption keys (CMEK) and their IP allowlist. This holds even though the customer is the one being billed.